**What to do with comments that label code as generated or hand-written**

A contributor editing a block in the Anthropic SDK for TypeScript may come across a comment saying the code is hand-written or generated. Because that block is already being changed, the comment should be deleted. New comments of either kind should not be introduced. Ownership of a line is instead checked by diffing against the generator's output, found through the `Stainless-Generated-From: <sha>` commit trailer. These instructions come from the CLAUDE.md in anthropics/anthropic-sdk-typescript.